OpusClip, a video-clipping plugin in the Claude marketplace, lets users refine the edits on their short clips. Its listing names three refinements: reframing, auto-captions, and censoring sensitive moments. Beyond editing, the OpusClip plugin also lets users organize their clips into collections.